A quality engineer at a logistics company already runs her tests on Functionize, and she wants Claude to work with that platform directly. She also wants Claude to have guidance on using the platform properly, beyond a bare connection.

Functionize MCP, a plugin listed in the Claude marketplace on claude.com, covers both needs. It connects Claude to the hosted Functionize MCP server, and it bundles skills for driving that server well. According to the listing, the skills address three areas: test authoring, session management, and agent-orchestration workflows.

To get it, she opens the listing at https://claude.com/marketplace/plugins/functionize-mcp and selects "Add to Claude". The connection and the skills come together in the one plugin.